Claude Sonnet 5.6 has the model ID `claude-sonnet-5-6` on the Claude API, Claude Platform on AWS, Microsoft Foundry, and Claude Models on Google Cloud in both its Anthropic managed and Google managed forms. The ID is fixed: it carries no date suffix, and no separate alias exists. Amazon Bedrock uses a different ID, `global.anthropic.claude-sonnet-5-6`. With the Python SDK on the Claude API, the ID goes in `model`:

```python
client = anthropic.Anthropic()

response = client.messages.create(
    model="claude-sonnet-5-6",
    max_tokens=4096,
    messages=[{"role": "user", "content": "Summarize the plot of Hamlet"}],
)
```